**I opened all five skills of the Claude for commerce shopping agent looking for the rule about only quoting real prices. It's in none of them. Where does it live?**

Check the system prompt. In the shopping agent of the open-source Claude for commerce blueprint, the five skills load on demand. Rules that the agent needs on most turns are kept in the system prompt instead. Grounding is one of those: the agent states products, prices, availability, and store terms only from tool results in the conversation. Cart and checkout semantics and presentation rules sit in the system prompt for the same reason. The deciding question is how often the agent needs a rule.